Whichever renderer is chosen, the target requirements for `rendererType` have to match it; that caution accompanies the video test in the Zoom plugin's Diagnostic Page Pattern example. There, renderer type 2 is paired with `videoCanvas` as the target, while the selected camera's ID is passed in a separate object:

```javascript
const videoResult = await prober.diagnoseVideo(
  { video: { deviceId: cameraId } },
  { rendererType: 2, target: videoCanvas }
);
```

The Zoom Probe SDK method being called on the `Prober` instance is `diagnoseVideo`.